Turning a project's repos, docs and trackers into a published status page takes one command and a pointer to those sources. Context is gathered from them, an HTML page is generated, and the result goes up as a private claude.ai artifact. For a project named my-project, the command is:

```
/project-artifact my-project
```

It runs the Project Artifact plugin from the Claude plugin marketplace.